A finance controller at a medical-device distributor hears that IT plans to put the company's Claude Enterprise organization and its Claude Console organization behind one shared login. He asks whether the two invoices will collapse into one and whether each team's usage will still be tracked separately.

The link IT is planning goes through a parent organization, the entity that stores single sign-on (SSO) settings shared across Claude and Console organizations. A parent organization manages identity and access only: domain verification, SSO configuration and user provisioning. Billing, invoicing and usage tracking are handled at the individual organization level and aren't affected by parent organization relationships. After the link, the Enterprise organization and the Console organization each keep their own billing, invoices and usage tracking, so the controller's process stays as it is.